**Agent SDK, tool loops and typed output in PHP**

*Our backend is all PHP. I assumed I could install the Agent SDK there and let it drive tool calls and give me typed results. Which package is that?*

No such package exists, because the Agent SDK is not available for PHP. The official Anthropic PHP SDK does cover the two needs you mention. For tool calls it has a tool runner, a helper you use in place of writing the tool loop manually. It is in beta and is reached through `$client->beta->messages->toolRunner()`. For structured output, the SDK supplies helpers based on `StructuredOutputModel` classes.

Check which client you use first: through at least version 1.22.0, the Bedrock `MantleClient` and the Microsoft Foundry `Foundry\Client` support neither helper.